Safety evaluations and deployment decisions for Claude Fable 5 are written up together with those for Claude Mythos 5, a model for defensive cybersecurity workflows that only organizations verified through Anthropic's verification programs can use. Someone researching either model therefore opens the same document. That shared document is the system card for Claude Fable 5 and Claude Mythos 5, hosted on anthropic.com.